**In what order do the events for one piece of a reply arrive?**

*Writing a state machine for Claude API streams with the Python SDK. What are the transitions for a single chunk of content?*

The unit you're modelling is a content block, such as a run of text or a `tool_use` (a tool call). Every block moves through three stages. First, `content_block_start` announces that a new text or `tool_use` block is beginning. Next come `content_block_delta` events, one per token or chunk of incremental content. Finally, `content_block_stop` says that the block is complete.

```python
with client.messages.stream(
    model="claude-opus-5-6",
    max_tokens=64000,
    messages=[{"role": "user", "content": "Analyze this problem"}]
) as stream:
    for event in stream:
        if event.type == "content_block_start":
            print("open:", event.content_block.type)
        elif event.type == "content_block_delta":
            print("chunk:", event.delta.type)
        elif event.type == "content_block_stop":
            print("close")
```